**SEP-1613 requirements for MCP servers**

SEP-1613 (created 2025-10-06) gives Model Context Protocol (MCP) servers two obligations about the JSON schemas they embed in messages. Servers MUST generate schemas that conform to JSON Schema 2020-12 by default. Servers MUST also include an explicit `$schema` field, which declares the JSON Schema version in use, whenever they use a non-default dialect. The proposal is Final and preserved for the record, and the current MCP specification and changelog define what servers must do today.